**Jumping between editor and Claude, or starting a tab, in VS Code**

Pressing `Alt+Y` on Windows, `Cmd+Esc` on Mac or `Ctrl+Esc` on Linux moves focus back and forth between the editor and Claude in the Claude Code VS Code extension; the command is **Focus Input**. For a fresh conversation in an editor tab, press `Shift+Alt+Y` (Windows), `Cmd+Shift+Esc` (Mac) or `Ctrl+Shift+Esc` (Linux), which runs **Open in New Tab**. `Alt+Y` and `Shift+Alt+Y` need extension 2.1.335 or newer, and they remain the right keys in Windows windows attached to WSL, SSH hosts or dev containers.